**Q: Headers for the Claude API's Get Service Account call? Is the version one mandatory?**

It's optional. The beta organization endpoint `GET /v1/organizations/service_accounts/{service_account_id}` accepts two optional headers. One is `anthropic-version`, which takes a string. The other is `anthropic-beta`, which takes an array of `AnthropicBeta` values. This request sets the first and omits the second:

```bash
curl https://api.anthropic.com/v1/organizations/service_accounts/$SERVICE_ACCOUNT_ID \
    -H 'anthropic-version: 2026-10-21' \
    -H "Authorization: Bearer $ANTHROPIC_API_KEY"
```

Authentication is the part you cannot skip. The bearer value has to be an OAuth access token with the `org:admin` scope, despite the variable's name, because Admin API keys are not accepted.